**Briefing: Anthropic's Code Modernization Playbook**

The Code Modernization Playbook is a guide that Anthropic publishes on claude.com, listed as a 34-minute read. It is written for IT and engineering organizations, which it describes as being "at a crossroads" over what to do with their existing software.

The playbook opens by setting out three decisions. The broadest is whether an organization should maintain its legacy systems, meaning the older software it still runs, or upgrade them. A second concerns where engineers spend their time: a team can "keep the lights on," or it can allocate what the guide calls "precious engineering resources" to migrating its codebase to Python or Java. The last is about architecture. A monolith is an application built as one unit, and microservices are smaller separate services that divide its work. The guide asks whether to stick with a "battle-tested monolith" or to decompose it into microservices, a path that it calls a "complex journey."

After posing these alternatives, Anthropic's guide states its central argument in one sentence: "You don't have to choose between code modernization and shipping your next great feature." In the playbook's view, an organization can modernize its code and still deliver new features.

The guide also says what it offers readers. By its own description, it "delivers actionable strategies for identifying high-ROI modernization opportunities that align with strategic business objectives." ROI stands for return on investment, so the stated aim is to help an organization find the modernization work that has a high return and also fits its business strategy.